**Which networks does Buffer cover when used with Claude? I need Mastodon and Substack, not just the usual ones.**

Both are included. Buffer's listing in the Claude Marketplace says the social media tool works with "all major social media networks" and names twelve: Instagram, Facebook, LinkedIn, X, TikTok, YouTube, Pinterest, Threads, Bluesky, Mastodon, Google Business Profile and Substack. Once you connect the Buffer plugin, Claude can work across every channel in your Buffer account, so Mastodon and Substack channels held there are within reach along with the others.